**Keeping the Anthropic key out of Git in an MCP client project**

An API key has to stay secure, so the TypeScript tutorial for building a Model Context Protocol (MCP) client tells Git to ignore the file that stores it:

```bash
echo ".env" >> .gitignore
```

That ignored file is `.env`. It carries one line, where the placeholder stands in for a key obtained from the Claude Console:

```bash
ANTHROPIC_API_KEY=your-api-key-goes-here
```

The variable name the client expects for this Anthropic credential is `ANTHROPIC_API_KEY`.